Legacy ZDR, short for legacy zero data retention, is a Claude Platform arrangement under which Anthropic doesn't store your prompts or responses. That property makes it incompatible with customer-managed encryption keys (CMEK) inside a single workspace. CMEK encrypts stored data, so it depends on a workspace that retains something. A Claude Platform workspace can run under Legacy ZDR or carry a customer-managed key, but it can't do both at the same time.